Hye-jin runs a structural biology group whose datasets sit on the department cluster. They are far too large to move around conveniently, and her students queue protein structure predictions by hand on the lab's GPUs.

Claude Science suits this because it can run large jobs where the data is. It adds tools for scientific research to Claude, and with it Claude can work on her lab machine or cluster. Claude can run AlphaFold2, Boltz-2 and other models on her own GPUs, while Hye-jin guides the analysis.

Claude Science is in beta and requires a Pro, Max, Ultra, Team or Enterprise plan. Her group is on a Team plan, so an Owner first selects **Set up** in **Organization settings > Claude Science**. Members then select **Turn on Claude Science** at claude.ai/science, unless an Owner installed it for them.